status.claude.com is the Claude status page, the place to check for confirmed service incidents and outages. For any active incident it provides real-time updates on scope, impact, and resolution progress. Service incidents are disruptions where Claude is unavailable or significantly degraded for all or most users. Capacity issues caused by high demand are not shown there.